**Q: Claude Code showed "Usage limit reached · wrapping up" and kept going for a bit. What was that, and can I send another prompt while it's happening?**

You saw the Claude Code wrap-up allowance. If your plan's five-hour session limit is reached while Claude Code is partway through a response, it may continue briefly to finish the current step instead of stopping in the middle. The allowance covers only a response that is already in progress, so it doesn't extend to a new message sent after you reach the limit. It is small and capped, and the usage counts toward your weekly limit. Pro plans get it up to once per weekly usage period, while Max plans can get it at each five-hour limit, within the weekly limit. The rollout is gradual, so not every account may have it yet.